The `anthropic-workspace-id` header tells Claude Platform on AWS which workspace a request targets. It is required on inference and resource requests, including calls to the Messages API, the Models API, the Files API and Claude Managed Agents endpoints. Requests to the Admin API don't require it. The SDK's platform client, `AnthropicAWS` in Python, handles this header.